**Question:** Which exception goes where in the Anthropic C# SDK for null arguments, bad payloads and missing keys?

**Answer:** The style notes in the SDK's CLAUDE.md separate the three cases.

Public entry points guard reference arguments with `ArgumentNullException`. Past that boundary, values the signature declares non-nullable don't need re-checking.

Data that turns out absent or malformed at runtime, such as API payloads, raw JSON or URI segments, gets a descriptive `AnthropicInvalidDataException` rather than a null reference exception.

Keyed lookups come as a pair. `TryGetX` returns `null` or `false`, and `GetX` goes through the `Try` variant and throws `KeyNotFoundException`.